**`input_transformations` (beta Messages API response field)**

`input_transformations` is an optional array on the `BetaMessage` object returned by the beta Messages API (`POST /v1/messages`), and it can be `null`. It records two kinds of event: changes the API made to the request's input before the model saw it, and blocks that failed a binding check but were left unchanged. Binding checks compare a thinking block's origin (model, preceding conversation, organization, end user) with the current request. Each affected block gets one entry, and the entries follow request order. The field requires `anthropic-beta: thinking-binding-controls-2026-08-01`.

```json
{"input_transformations": [
  {"type": "thinking_dropped", "path": "messages.1.content.0", "reason": "model_binding_mismatch"}
]}
```